**I set `desktopHome` to `Standard` and the Claude tab vanished. What went wrong?**

*We deploy Claude Desktop on 3P through MDM. I wanted the combined chat and task tab on.*

The capital letter is the cause. Claude Desktop reads a value that it doesn't recognize, such as `Standard`, as `off`. With MDM or a bootstrap server, `desktopHome` is the key that controls Unified Claude, the single **Claude** tab for chats and tasks in Claude Desktop on third-party platforms (3P):

* `standard`: Unified Claude is on. This value also turns it on in earlier versions of Claude Desktop.
* `off`: the Claude tab is off.

Change your value to lowercase `standard`. A current version of Claude Desktop also reads an unset `desktopHome` as `standard` when it starts.